Say a calendar tool has just returned a Python dictionary such as `{"event_id": "evt_123", "status": "created", "title": "Planning"}`, and Claude needs to see it. The code converts the dictionary to a JSON string, attaches the `id` of the `tool_use` block that requested the call, and labels the type. With `block` as that request and `tool_results` as the list bound for the Claude API:

```python
tool_results.append(
    {
        "type": "tool_result",
        "tool_use_id": block.id,
        "content": json.dumps(result),
    }
)
```

This is the pattern for a successful `tool_result` block.